An inbound lead or a backlog of leads is measured against the ideal customer profile (ICP) by `lead-triage`. When a lead or opportunity has no owner, `route-lead` picks one and writes handoff notes. Fit and engagement are the criteria by which `account-tiering` scores accounts and sorts them into tiers. A strategic plan, new or refreshed, with key fields synced to the CRM, is the output of `account-plan`. Room to expand, backed by evidence and a set of opportunities to create, is surfaced by `expansion-whitespace`. All five ship in Anthropic's Sales plugin.